**Can Claude overwrite the file where Claude Code keeps my login? Slightly nervous newcomer here.**

Not through its file tools, starting with Claude Code 2.1.326. That release changed Claude's file tools to refuse writes to Claude Code's sign-in files, with `.credentials.json` given as an example. The shell route was tightened as well, though in a different way: the Bash permission check, which decides whether a shell command needs your approval, was changed to ask before more commands reach those sign-in files. So a write through a file tool is refused outright, while more of the Bash commands that touch the sign-in files stop and ask you first.